**Finance wants a ceiling on what a single Managed Agents session can spend. We're on the Rust SDK. At what point is that ceiling set?**

At creation, and only then. A Claude Managed Agents session takes a budget, its spending cap, through `.budget(BetaManagedAgentsBudget::limit(cap))` on `SessionCreateParams`. The `cap` is a `BetaMonetaryAmount` expressed in cents.

```rust
use anthropic::types::beta::sessions::{BetaManagedAgentsBudget, SessionCreateParams};
use anthropic::types::beta::{BetaCurrency, BetaMonetaryAmount};

// $25.00
let cap = BetaMonetaryAmount::builder().amount("2500").currency(BetaCurrency::Usd).build();
let params = SessionCreateParams::builder()
    .agent(&agent_id)
    .environment_id(&environment_id)
    .build()
    .budget(BetaManagedAgentsBudget::limit(cap));
let session = client.beta().sessions().create(params).await?;
```

A budget can't be added after the session is created, so every code path that calls the beta method `sessions().create` and needs a cap has to include `.budget(...)` in its parameters.